While adding a second Claude model to a recipe-planning chatbot, a developer wonders whether the request setting tied to replayed reasoning has to be switched on and off per model. A lookup table of model names is half written.

That setting is the `block_binding` object, part of preserved thinking on the Claude API, where earlier `thinking` blocks are checked against the conversation when they are sent back. Its acceptance depends on the request's `thinking` type: the object is accepted wherever that type allows it. On every Claude model that runs the preserved-thinking check, the type that allows it is `adaptive`.

So the thing to verify for each such model in the route is that its requests use `thinking` type `adaptive`. The developer can then leave `block_binding` and the beta header in place when the conversation moves between models, and send each one the same `messages`.